**Q: Are tasks still part of core MCP? I learned them from SEP-1686 and figured they were staying in the base protocol.**

They are moving out of it. Tasks, the Model Context Protocol (MCP) mechanism for making a request now and fetching its result later, were proposed in SEP-1686 (created 2025-10-20) and shipped as an experimental feature in the `2025-11-25` specification. The draft MCP specification takes them out of the core protocol and places them in an extension identified as `io.modelcontextprotocol/tasks`. That extension is defined by a different proposal, SEP-2663.

If you are working against the draft specification, look for tasks under `io.modelcontextprotocol/tasks` and SEP-2663. SEP-1686 describes only the earlier experimental design and is kept as a historical record.